The Claude Code extension for VS Code can add Claude in Chrome instructions to the messages of a session. A user who wants those instructions left out while keeping the browser tools got a way to do so in version 2.1.314 (October 30, 2026), when an existing variable was extended to block the addition. That variable is `CLAUDE_CODE_DISABLE_CFC_PROMPT`.